**Half of our Claude project upload events have no Purview label data at all. That means the field is switched off for our org, right?**

You can't conclude that from the gap. In the Compliance API activity feed (`GET /v1/compliance/activities`), `purview_sensitivity_labels` on the `claude_project_document_uploaded` activity holds the Microsoft Purview sensitivity labels of the file a document's text came from. It is null or absent whenever no answer was recorded.

One possible cause is that Anthropic had not enabled the field for your organization. Another is that the document was saved from text alone, without its file. Those are examples, and an absent value does not show that the field was off. Read a null or missing value only as "no answer recorded" for that upload.